**Our clients already set session budgets, but workflow runs overshoot them. Which server settings in self-hosted Claude Managed Agents shrink the overshoot?**

Reduce how many agents work at the same time. In dynamic workflows (beta), a run's agents are threads of the session, and each running agent finishes its current model request after the budget is reached. Fewer concurrent agents means fewer such requests.

Two settings control this:

* `workflows.max_live_threads_per_run` applies to each new run.
* `workflows.max_live_threads` applies to all of a session's runs.

Lower them in the server's settings file and then apply the change.